# Interrupted Work in Claude Desktop: Limits, Sleep and Lost Connections

Long tasks can stall because a usage limit is reached, because the computer goes to sleep, or because the model cannot be reached. Claude Desktop v1.46388.1, released on 2026-09-04, added a feature for each cause. Two of them were for the Code tab and one was for Cowork.

**Usage limits (Code).** The release added a queue for messages sent while the 5-hour usage limit is reached. Such messages no longer failed. They waited above the composer, the box where messages are typed, and the user could edit them, cancel them, or send them when ready.

**Idle sleep (Code).** The same release stopped the computer from idle-sleeping while Claude was working in the Code tab. It provided these controls:

- a "Keep computer awake while Claude works" setting under Settings > Claude Code
- a "Keep awake on battery power" option in the same place
- a "Keep computer awake for this session" item in the session menu

A one-time notice after a long task came with the feature.

**Unreachable model (Cowork).** Scheduled tasks gained automatic re-runs after 5, 15, and 30 minutes. The condition was specific: the task could not reach the model at all. The release note's example was the moment right after a computer wakes behind a VPN.

The three features differed in who acted next. As introduced on 2026-09-04, the queue left sending to the person, while a scheduled task's re-runs were automatic. That changed for held messages in v1.49585.0 (2026-09-08), which added automatic sending when the 5-hour limit resets and kept the options to edit, cancel, or send early.